**Meeting metrics and webinar metrics compared in the Zoom plugin**

The partner-built Zoom plugin in Anthropic's knowledge-work-plugins GitHub repository includes a usage-reporting guide with sample JavaScript for both meetings and webinars. The two examples differ in what they fetch and what they measure.

**Data fetched.** The meeting example works from a single participant list. The webinar example calls four endpoints under `https://api.zoom.us/v2/report/webinars/{webinarId}/` and runs them in parallel with `Promise.all`.

| Webinar endpoint | Response field read |
|---|---|
| `participants` (panelists plus attendees) | `participants` |
| `absentees` | `registrants` |
| `qa` | `questions` |
| `polls` | `questions` |

**Counting people.** For a meeting, the code removes duplicates with `new Set(participants.map(p => p.user_email || p.name))`, so the email identifies a person and the name serves as the fallback. For a webinar, the attendee count is `participants.length`, and registrations are that number plus `absentees.length`. Sets appear in the webinar code for counting the unique emails that took part in Q&A and in polls.

**Duration.** Meeting attendance is calculated per participant by subtracting `join_time` from `leave_time` and converting the result to minutes. The webinar example averages each participant's `duration` field.

**Rates.** The webinar example computes three percentages, each to one decimal place. Attendance rate divides attendees by registrations. Q&A participation and poll participation each divide unique participating emails by attendees. The result also includes the total number of questions.